**A consultancy's read-only report across client accounts**

A consultancy's reporting agent holds keys supplied by several clients. From a `limited` cloud sandbox on Claude Managed Agents (beta, header `managed-agents-2026-04-01`), it lists each client's agents, vaults and memory stores. The developer assumes that code which only looks at things is safe.

Reads are restricted too when the key belongs to an organization other than the session's. Such a key gets 403 on:

- Requests for agents, sessions, environments or deployments, including reads. (Create and update calls return 400 or 403.)
- Requests that read or archive vaults or vault credentials.
- Requests that read memory stores, memories or memory versions.

The client keys all fall in this category, since the session belongs to the consultancy. The errors reach sandboxes in stages from December 14, 2026, so the client lookups should move out of the sandbox even if the report still generates today.